How hard Claude works in a given Slack thread can be set by the people in it, as of the week of December 14–18, 2026. Anthropic's changelog describes this for Claude Tag in Slack: mention Claude in the thread along with the `!effort` keyword and a level. To choose the level `xhigh`, the mention includes:

```
!effort xhigh
```